Kofi's stock rose 8% after hours. He has typed "help with earnings" and realizes it says nothing about the documents, his spreadsheet or what he needs by morning.

A good Claude Cowork prompt for a post-earnings update lists the steps. With his model folder attached and the S&P Global connector enabled, Kofi can send:

```
ACME just jumped 8% after hours — what's driving this? I need to update my model and build a page for tomorrow's PM meeting.

Steps:
• Pull the earnings release and call transcript from S&P
• Read my model in the folder and flag where my forecast was off
• Tell me which assumptions the transcript doesn't support
• Give me a brief I can take into Excel — cell refs, what to change, why

Show me the flags before I touch anything.
```

The last step produces the brief that he carries into Claude for Excel, where the cell edits are made.